Typing a secrets-file entry id into the ordinary value field of the Claude Tag custom connector form doesn't create a link to your self-hosted Agent Proxy. The text gets saved as if it were the actual secret. A person who lacks permission to manage the whole organization should hand the task of saving the credential to someone who holds it. Leave the id out of that field whenever the form is missing the **Use secret references from your self-hosted agent proxy** checkbox.